**400 error right after I dropped a tool from `tools`. I only wanted Claude to quit calling it. Its async call ended several turns ago.**

That removal is the cause. When your application answers a custom tool call on the Claude API with `"status": "running"`, the tool's definition has to appear in every later request of the conversation, including requests after the call has ended. A request without it returns a 400 error. Put the definition back, and use mid-conversation tool changes to stop Claude from calling the tool. A related rule applies to `messages`: for as long as an async call is running, keep the call and every one of its results in the history that you send.